"The accounting ledger that helps you scale your judgment" is how one plugin listing in the Claude marketplace characterizes its product. The product in question is Kick, and the phrase comes from the page at claude.com/marketplace/plugins/kick-co. It identifies Kick as a ledger for accounting, and the claim about scaling judgment belongs to the listing itself.